Because Zoom SDK and API names can change from one version to another, the names used in an integration should be checked against the docs or raw-docs before release. This warning comes from the "Meeting SDK Web Client View 5-Minute Preflight Runbook" in the Zoom plugin for Claude, part of Anthropic's knowledge-work-plugins repository. That runbook is optional: it calls itself a recommended operational convention rather than a required skill file, and it names `SKILL.md` as the skill's entrypoint.